An IT administrator trimmed Claude Code down for a training lab by switching off the skills that ship with it. A student then types `/doctor`, it still works, and the administrator suspects that the configuration failed to load.

What he sees is expected. His settings contain this key, which removes Claude Code's bundled skills and bundled workflows:

```json
{
  "disableBundledSkills": true
}
```

With `disableBundledSkills` set to `true`, built-in commands such as `/init` are hidden from the model but can still be typed, and `/doctor` stays typable in the same way. A working `/doctor` therefore says nothing about whether the setting loaded. To hide `/doctor`, he needs to set a separate switch, `DISABLE_DOCTOR_COMMAND`, instead.